**Q: I'm hooking Claude Tag up to our Google Cloud project. Do I have to make a service account for it, or is there another way?**

You don't have to. A Claude Tag Google Cloud identity connection supports two forms of granting access, and you pick one. In the first, you grant IAM roles directly to the federated identity, meaning the identity Claude gets by exchanging its short-lived token at your workload identity pool. In the second, you create a dedicated service account, give it the roles, and Claude acts as that account.

Your choice decides one step when you connect the identity under **Cloud roles** in Claude's admin settings. For the service account form, enter its email in **Service account to act as (optional)**. To have Claude act as the federated identity itself, leave that field empty.